**How to read the tool names in the Similarweb plugin for Claude**

The Similarweb plugin in the Claude marketplace lists 22 tools for websites, pages, segments and apps. Their names follow a pattern that can be read in three steps.

**Step 1: skip the prefix.** All 22 names open with "get-", so the prefix does not distinguish one tool from another.

**Step 2: read the subject.** The next word says what the tool concerns. A name that continues with `segments` is one of the two segment tools, `get-segments-traffic-and-engagement` and `get-segments-traffic-sources`. A name that continues with `app` is one of the two mobile app tools, `get-app-engagement-installs-penetration` and `get-app-app-store-rank`. Website tools use either the plural `websites` or the singular `website`, and the two advertising tools show both spellings: `get-websites-ppc-spend` is plural, while `get-website-analysis-ad-networks-agg` is singular.

**Step 3: read the topic and check the ending.** The rest of the name gives the topic, and some names finish with `-agg`. The six audience tools illustrate this:

- `get-websites-audience-interests-agg`
- `get-websites-audience-overlap-agg`
- `get-websites-deduplicated-audience`
- `get-websites-demographics-agg`
- `get-websites-traffic-by-demographics-agg`
- `get-websites-geography-agg`

Five of these six end in `-agg`, and `get-websites-deduplicated-audience` is the exception. Among the advertising tools only the ad networks tool has the suffix. Neither segment tool has it, and neither app tool does.